# Worked example: rolling out a Claude Code plugin with no administrator

Priya maintains a Claude Code plugin called `code-formatter` and wants the whole company to use it. A company rollout can involve the marketplace owner, an administrator of managed settings, and each user, but Priya has no administrator to call on. Each person therefore adds the marketplace and installs the plugin themselves.

**Priya's part.** She keeps the `marketplace.json` catalog, whose top-level `name` is `team-plugins`, in a GitLab repository that only the company can read. Then she sends the commands for that host, to be run in a Claude Code session:

```
/plugin marketplace add https://gitlab.example.com/team/plugins.git
/plugin install code-formatter@team-plugins
```

Her message also states what each machine needs: `git`, read access to the private repository, and credentials already stored. Because the remote is HTTPS, background auto-update needs a git credential helper that supplies a stored credential without prompting. Git Credential Manager, the macOS Keychain helper and `git-credential-store` qualify once they hold a credential for `gitlab.example.com`.

**Daniel's part.** Daniel wants releases to arrive unattended. After installing, he opens `/plugin`, goes to **Marketplaces**, selects `team-plugins`, and turns on auto-update.

**Mei's part.** Mei leaves auto-update off and pulls changes when she chooses, either with `/plugin marketplace update team-plugins` in a session or from her shell:

```bash
claude plugin update code-formatter@team-plugins
```

**The first release.** Priya pushes a fix but leaves `"version": "1.0.0"` in `plugin.json`. Neither Daniel nor Mei receives it, because Claude Code delivers a new copy of a plugin only when its computed version changes. Once she bumps the version, Daniel gets the fix through auto-update and Mei gets it on her next manual update.